**A colleague says Anthropic can't see Purview labels unless Send file content is enabled in Inference hooks. Is she right?**

She isn't. Anthropic reads Microsoft Purview Information Protection labels out of the uploaded file's own bytes, and it does so with **Send file content** on or off. That switch decides only whether the whole file is added to the file frame, the request your AI security server gets for a checked upload.

The real limit is the format: labels are read from Word, Excel, PowerPoint and PDF files. For other kinds, such as images or text files, the frame reports `not_applicable`. File checks and label reads are a beta part of Inference hooks, which only Claude Enterprise organizations can use.